In the left terminal window, an amateur radio operator's logbook summarizer calls Claude without trouble. In a second window, opened separately a few minutes later, the same program has no credential to use.

The difference comes from how the Developer API key, the secret that lets code call the Claude API, was set. The operator had typed this in the left window:

```bash
export ANTHROPIC_API_KEY="sk-ant-..."
```

That command sets the variable for the current shell session and no other. The Claude SDK and the CLI read `ANTHROPIC_API_KEY` automatically, but the separately opened shell never received it. Running the same `export` line in the second window fixes that session. Having the variable present in every new shell is a separate setup, as is setting it on Windows. The CLI authentication options page covers both under "API key".